Three design questions come up when routing Claude events into a SIEM, a security information and event management system. How will you consume the feed? How will the SIEM correlate the events? What retention approach will you take? The interface supplying the events is Anthropic's Compliance API, which can also get changes on the Security posture page into your SIEM and other security tools.